For work with the events of public companies, one Claude marketplace plugin has tool names that cover listing events, getting an event, listing event types and getting an event summary. The identifiers are written as follows:

```
list_events
get_event
list_event_types
get_event_summary
```

These four event tools are part of the Quartr plugin, whose listing on claude.com shows 24 tools in total.